Near the end of setup, a general counsel at a private company realizes she may have breezed past a question or two and cannot remember which. The cold-start-interview skill of Anthropic's corporate-legal plugin (claude-for-legal repository) builds in a review for this. Before writing the practice profile, the configuration file the plugin's commands read, Claude is to list any questions that were skipped or answered with placeholders, especially the seed documents for each active module. It says: "Before I write your practice profile, here's what's still open: [list]. Want to fill any of these now, or leave them as placeholders?" and then waits. The skill forbids writing a profile with silent gaps, since every placeholder should be a deliberate choice she made to skip, "not a question that scrolled past."